**How the asana-api skill describes Asana's REST API**

Anthropic's GitHub repository anthropics/claude-tag-plugins holds plugins that connect @claude to common SaaS services, one plugin per service. The asana plugin contains a skill named asana-api, and that skill includes an endpoint reference for the Asana REST API in the file references/api.md. The reference covers users and workspaces, projects and sections, tasks, task search, stories (comments and activity), subtasks and dependencies, tags, attachments, custom fields, teams and portfolios, webhooks, the Batch API and audit log events.

A few conventions hold across all of these endpoints. According to the reference, every endpoint is rooted at `https://app.asana.com/api/1.0`. Each request carries two headers, and a request that writes data adds the third header shown here:

```
Authorization: Bearer ${ASANA_TOKEN}
Accept: application/json
Content-Type: application/json
```

Within the skill, the runtime injects the token's value, so a placeholder is fine.

Payloads travel in a wrapper object. A read comes back as `{"data": ...}`, and an error comes back as `{"errors": [...]}`. A write sends its content as `{"data": {...}}`, and it may place an `{"options": {...}}` object beside `data` to carry `opt_fields` or `opt_pretty`.

Objects are identified by a key called `gid`, which is a string. A compact record holds only three fields: `gid`, `name` and `resource_type`. To see anything beyond those three, the caller expands the record by naming further fields in `opt_fields`.